**Got a 400 from `{"header": true, "body": null}`. Why?**

*One location is clearly enabled, so I don't see the problem. It's the `injection_location` on a Claude Managed Agents environment-variable vault credential.*

The explicit `null` is the problem. Create and update both return 400 if `null` is sent for `header`, for `body`, or for the whole `injection_location` object. Leave the field out:

```json
{"header": true}
```

On create, the missing `body` becomes `false`; on update, it stays as it was. The other trigger for a 400 is a request that would leave both locations disabled, because a credential needs at least one enabled. Since updates merge, a one-field update can cause that when the other field is already `false`.